Deferring tool definitions is what the tool search tool offers to a Claude API application that needs to conserve context. Tool definitions are part of the request, so they count toward the context window just as the system prompt and messages do. Using the tool search tool to defer them lowers the share of the window that the definitions themselves consume.